**Does Claude Managed Agents have an "append" mode for session overrides? I only want to add to the agent's tool list.**

No. Whatever value you give a field in an `agent_with_overrides` object, the per-session override form of `agent` in Claude Managed Agents (beta), takes the place of the agent's value for that field. Nothing is merged.

For tools, that means sending the whole set. If the agent has four tools and the session needs a fifth, the `tools` override has to contain all five. Send the new tool by itself and the session runs with that single tool. The same replacement rule covers `model`, `system`, `mcp_servers` and `skills`. When you want a field kept exactly as the agent defines it, omit the field and the session inherits it.